An IT specialist named Dele supports a sales team whose calls keep stuttering, and he wants a thorough connection test on an internal page. Reading the code, he sees two address arguments and is unsure whether anyone chose their values deliberately.

He is using the Zoom Probe SDK, Zoom's kit for web diagnostics. The Probe SDK runbook in the partner-built Zoom plugin (Anthropic's knowledge-work-plugins repository) covers this under required inputs: for comprehensive network diagnostics, verify the strategy for the optional JS/WASM URL override.

The call listed in the runbook's lifecycle takes both URLs:

```
startToDiagnose(jsUrl, wasmUrl, config, statsListener)
```

The override is optional, so Dele's job is to confirm whether his page overrides these URLs and what it passes as `jsUrl` and `wasmUrl`. The runbook also warns that API and option naming can drift by version.